**`CLAUDE_CODE_ADDITIONAL_DIRECTORIES_CLAUDE_MD`**

`CLAUDE_CODE_ADDITIONAL_DIRECTORIES_CLAUDE_MD` is an environment variable that makes Claude Code load memory files, such as CLAUDE.md, from directories added with `--add-dir`. Those files are not loaded by default.

```bash
CLAUDE_CODE_ADDITIONAL_DIRECTORIES_CLAUDE_MD=1 claude --add-dir ../shared-config
```

Written inline like this, the variable is set for that one launch in Bash or Zsh. To keep it on for every session, add it to the `env` block in `~/.claude/settings.json`.